**Context window requirement for Claude Code's fallback model on cloud providers**

The automatic fallback model, which Claude Code uses to re-run a safety-flagged request, must have a context window at least as large as the session's on Amazon Bedrock, Google Cloud's Agent Platform, and Microsoft Foundry. Fable models, Opus 5 and later, and Sonnet 5.5 and later default to the 1M context window on these providers. Pin a fallback that also defaults to 1M, such as Opus 4.8 in `ANTHROPIC_DEFAULT_OPUS_MODEL` or Sonnet 5 in `ANTHROPIC_DEFAULT_SONNET_MODEL`. Use an ID that Claude Code can match to the model.